Stateful load balancing, as described in Model Context Protocol (MCP) proposal SEP-2322 (created 2026-02-03), uses cookies so that the client's follow-up to an elicitation, a server's request for more input, reaches the same server instance as the original request. It is often cheaper than a persistent storage layer. The drawbacks are special load balancer configuration that is often hard to manage, uneven load distribution that raises running costs, and clients having to propagate the cookies. The tool implementation must also still match the elicitation with the ongoing tool call.